**Beginner question: which Python SDK method do I call to withdraw a tool partway through a chat, and where does the beta flag go?**

Call `client.beta.messages.create` and pass the header through `betas`, since mid-conversation tool changes are in beta:

```python
client = anthropic.Anthropic()

tools = [{
    "name": "get_weather",
    "description": "Get the current weather for a location.",
    "input_schema": {
        "type": "object",
        "properties": {"location": {"type": "string", "description": "City name"}},
        "required": ["location"],
    },
}]

response = client.beta.messages.create(
    model="claude-opus-5-6",
    max_tokens=1024,
    betas=["inline-tools-2026-09-15"],
    tools=tools,
    messages=[
        {"role": "user", "content": "Say OK."},
        {"role": "system", "content": [
            {"type": "tool_removal",
             "tool": {"type": "tool_reference", "name": "get_weather"}},
        ]},
    ],
)
```

`get_weather` stays in `tools`, while the appended system message withdraws it from that point on. Earlier turns remain byte-identical, so the prompt cache still hits. On Amazon Bedrock and Google-managed Claude Models on Google Cloud, the header is `mid-conversation-tool-changes-2026-07-01` instead.